**Restricting a federation rule to main-branch pushes of one repository**

To let a production deploy pipeline obtain Claude API tokens only for pushes to one repository's main branch, the federation rule has to test the event, the branch and the repository in the incoming JWT. The event is fixed with `event_name: "push"` and the branch with `ref: "refs/heads/main"`, while `repository_id` and `repository_owner_id` identify the repository and its owner. Each pair is compared exactly. In a request to `POST /v1/organizations/federation_rules`, all four belong in `match.claims`:

```json
{"match": {"claims": {"event_name": "push", "ref": "refs/heads/main", "repository_id": "123456789", "repository_owner_id": "987654321"}}}
```